Starting a new SAPUI5 or OpenUI5 project, confirming that it is valid, running the UI5 linter, looking something up in the API documentation, and pulling in development guidelines and best practices are all tasks that one Claude marketplace plugin says it handles. According to its listing, which presents it as a plugin for Claude and for coding agents, the tool that does these things is called UI5.